**Why does Qonto's AI team talk so much about trust when it describes its finance agents?**

Sophie Cornay, Business Unit Manager of Qonto's AI Lab, treats trust as the condition that has to be met before the agents deliver anything useful. Qonto, which provides banking and bookkeeping for businesses in Europe, built AI agents into its app, and their most complex work runs on Claude. In Cornay's words: "Users need to trust your agent. Otherwise they don't delegate, and the value is when they start delegating." Her reasoning runs as a chain. An agent produces value once a customer hands it a task, such as preparing a transfer or drafting an invoice, and a customer hands over that task only after coming to trust the agent.